**Two requirements on a token handed to Anthropic**

Limit where the token is valid, and say when it ends. An authorization server meets both requirements after a Claude Managed Agents workload authorization grant, the beta JWT that Anthropic sends on an agent's behalf, has cleared all verification. If the request asked for `https://mcp.example.com/mcp`, the bearer token's audience is restricted to that `resource` value. Anthropic needs the lifetime in order to renew ahead of expiry, so the body never omits `expires_in`:

```json
{"access_token": "eyJhbGciOiJSUzI1NiIs...", "token_type": "Bearer", "expires_in": 300, "scope": "tickets:read"}
```